**I searched GitHub for a repo called just "anthropic", since that's what I pip install. Nothing matched what I wanted. What's the real name?**

The repository name differs from the package name. The Anthropic Python SDK installs as `anthropic`:

```bash
pip install anthropic
```

Its GitHub repository is `anthropics/anthropic-sdk-python`, at https://github.com/anthropics/anthropic-sdk-python. Note the plural `anthropics` in the owner part of the address. The repository also hosts the v1 migration guide, which lists the breaking changes for anyone upgrading from a 0.x release of the SDK: https://github.com/anthropics/anthropic-sdk-python/blob/main/MIGRATION.md. If what you're after is every Claude API method and parameter, the Python API Reference covers those.